**Zoom Team Chat API and Chatbot API Compared**

Zoom Team Chat has one API for posting as a user (the Team Chat API) and another for posting as a bot (the Chatbot API). They overlap on basic content and diverge on everything interactive.

| Aspect | Team Chat API | Chatbot API |
|---|---|---|
| Send endpoint | `POST https://api.zoom.us/v2/chat/users/me/messages` | `POST https://api.zoom.us/v2/im/chat/messages` |
| Authentication | User OAuth | Client Credentials grant |
| Scopes | `chat_message:write`, `chat_channel:read` | `imchat:bot` (auto-added) |
| Message format | Plain text or markdown | Rich cards with components |

Three features are common to both. Each API can send plain text, each can send markdown, and each supports images. Image support is not identical, however: it is basic on the Team Chat side and rich on the Chatbot side.

Eight features belong to the Chatbot API alone. Four concern what a message can contain, namely rich cards, buttons, forms and dropdowns. The other four concern how the application hears from users, namely slash commands, webhooks, button click handling and form submissions. The Team Chat API supports none of the eight.

In practice, a line such as "Reminder: Team meeting in 15 minutes" uses only plain text, which either API can carry. A support message that asks "How can I help you?" and offers `[Help Center] [Contact Support] [Report Bug]` depends on buttons and click handling, so it has to go through `/v2/im/chat/messages`.